A release engineer, Ingrid, runs `claude -p` in a script with an API key from her company's Claude Console organization. Since an update, that organization's restrictions still apply, but its hooks no longer run and its MCP servers are missing.

The machine's managed settings contain `allowedAdminConsoleOrgUUIDs` with only the company's Enterprise Admin Console organization, and Ingrid isn't signed in to it. For an organization that isn't in the list, Claude Code 2.1.337 and later apply only the restrictions in its server-managed settings in `claude -p`, the Agent SDK, and the VS Code extension. The hooks, environment variables, helpers, plugins, and allow rules in those settings don't apply. No session of any kind, including an interactive terminal session, loads the MCP servers that those settings define.

These limits cover unlisted organizations, so her admin should add the Claude Console organization's ID to the list.